**Resolving `Marketplace "<name>" is already added from a different source`**

This Claude Code error follows an install with `--marketplace <source>` whose catalog name matches a marketplace added earlier from another source. The fix depends on which source you want. To keep the marketplace you already added, install from it by name:

```text
/plugin install <plugin>@<name>
```

To switch to the new source, remove the existing marketplace and then retry the install:

```text
/plugin marketplace remove <name>
```